Four rows is the minimum, and five to seven is the ideal, for the table that anchors brand identity in guidelines from Brand Voice, Tribe AI's plugin for Claude Cowork. Each row sets a voice attribute and its brief description beside a counter-trait that content should avoid. These row counts come from the usage notes of the plugin's guideline template, and they apply to the table named "We Are / We Are Not".